A dental-supply distributor wants an agent that posts order alerts to Slack. The developer has done nothing for a week, assuming that design can't begin until IT hands over the Slack credential.

Claude Managed Agents doesn't need it yet. Credentials bind at session setup, through `sessions.create()`, and a session is one run of the agent. Both the agent config (tools, skills, model, system prompt) and the environment config (the sandbox) can be designed before any credential is collected.

The onboarding flow calls this value before credentials. The developer flags the Slack credential when the design first calls for it, so the later request is no surprise. He collects it once at session setup, where it binds and a smoke test exercises it.